Reviewing a colleague's design, a staff engineer notices that many agent sessions will share one Docker host and that each has saved memories. He asks whether one session could get at another's.

The answer depends on which credential is inside the container. Anthropic's `claude-quickstarts` repository shows both cases for Claude Managed Agents in `managed-agents/self-hosted-sandboxes`. In the baseline `docker/` demo, the environment key, the credential used to poll the environment's work queue, goes into every container, and an agent can read its container's environment. There the containers protect only the host.

The `docker-memory/` demo is built differently. The environment key never enters a container. Each container authenticates with a per-session token instead, so a session cannot reach another session's work or memories. For the colleague's design, `docker-memory/` is the demo to follow.